A documentation lead, Obi, has an automated link check that starts in three ways: nightly, on pull requests, and on a request from an old script. The script is retired and the nightly run is redundant, so he wants to keep only the pull request behavior without rebuilding anything.

The check is a Claude Code cloud scheduled task (research preview on Pro, Max, Ultra, Team and Enterprise plans). It starts when one of its triggers matches, and triggers can be added or removed at any time in the **Trigger** row of the task's edit dialog.

With two or more triggers, each has a trash icon. For a schedule or GitHub event trigger, Obi clicks the trash icon and then **Save changes**, which is how the nightly run goes away. An API trigger is different: he removes the script's trigger by deleting its token instead.